**Quick sanity check. We're a Canadian company with a customer in the United States, account number cust-4410 in our CRM. What goes in `country` and `reference_id` on their Claude API user profile?**

Both fields describe the end customer, and both sit inside `external_user_details` on the user profile, the Claude Platform record for that customer. `country` is the customer's country, not yours, so send `US`. `reference_id` takes your own stable identifier for the customer, so the account number fits, and the value doesn't have to be unique. With the Python SDK:

```python
client = anthropic.Anthropic()

profile = client.user_profiles.create(
    external_user_details={"reference_id": "cust-4410", "country": "US"},
)
```